Ingrid's manager wants a single figure for how well the Claude prompt behind their museum's visitor Q&A tool is doing. All she has is a column of individual marks, one for each test question, some high and some low.

In a prompt evaluation workflow, as taught in the Claude Academy course on Claude with Amazon Bedrock, those marks come from a grader that scores each of Claude's responses, typically from 1 to 10. The workflow averages the scores together to get one overall performance metric for that prompt version.

The course's example has three test questions: "What's 2+2?", "How do I make oatmeal?" and "How far away is the Moon?". Their responses scored 10, 4 and 9 respectively, which gave an average of 7.66. Ingrid averages her own column the same way, reports that number as the baseline, and compares later prompt versions against it.